Recurring work on self-hosted Claude Managed Agents (access is requested from your Anthropic account team) can be triggered in two ways, and your authorization setup decides which. Servers whose built-in roles were replaced by your own authorization service need something like cron to start every session, and any schedules created earlier halt with no alert. Servers that keep the built-in roles can run the agent at set times themselves, one fresh session per run, using a scheduled deployment.